**`starting_at` on a per-user cost row**

`starting_at` is a field on each row of the `data` array returned by Get Per-User Cost (`GET /v1/organizations/analytics/user_cost_report`), a legacy Claude API analytics endpoint for organizations on a Claude Enterprise plan. It gives the inclusive start of the row's UTC time bucket as an RFC 3339 timestamp. The field is populated only when the request sets the `bucket_width` query parameter, which accepts `"1d"`, `"1h"` or `"1m"`. In every other request it is null.

```json
"starting_at": "2019-12-27T18:11:19.117Z"
```